**`create()` fails after raising `max_tokens` in Rust**

*I bumped `max_tokens` to 64000 for long reports, and now `create()` in the Claude API Rust SDK errors out. I figured the server was rejecting my request. What's going on?*

The request never got as far as the server. With the default timeout, the Rust SDK's non-streaming `create()` fails before sending when `max_tokens`, the limit on output length, is above 21,333. Requests over that threshold should be streamed with `create_stream`:

```rust
let params = params.max_tokens(64000);
let mut stream = client.messages().create_stream(params).accumulate().await?;
let message = stream.final_message().await?;
```

Switching doesn't force you to process events. Calling `accumulate()` before `.await` makes the stream build the full message, and `final_message()` returns it, so your report code still receives one complete response.